`user_id` is an optional field on rows from Get Skill Usage, the beta analytics endpoint available to organizations on a Claude Enterprise plan. It holds a tagged user identifier such as `user_...` and shows which member a row's skill usage belongs to. The field is present only when the request grouped by `user_id`:

```
GET /v1/organizations/analytics/skills?group_by[]=user_id
```